`browser_toolset_20260801` is Claude's browser toolset. As the Browser Toolset Quickstart in anthropics/claude-quickstarts describes it, the developer declares a single toolset entry in `tools`. From that one entry, the model calls each browser action as its own tool: `navigate`, `read_page`, `left_click` and the rest. The calls are then executed by a driver, the code that runs them in an actual browser.